# Troubleshooting: Claude for M365 chat history looks empty or different

**Symptom.** A user opens Claude for M365 and earlier conversations are missing from the list.

Chat history is stored on the device, in the browser storage of the Office webview. Find out what changed recently and match it to a case below.

**The add-in was uninstalled and reinstalled.** This is not the cause. Reinstalling the same add-in leaves chat history and the rest of the stored data intact, so keep looking.

**The user is on another device or browser.** Nothing syncs between devices or browsers, apart from a skill that the user saved to their Claude account. The conversations remain where they were created.

**The manifest type was swapped.** Replacing the standard manifest with the custom third-party manifest, or the reverse, changes the connection mode, and Claude for M365 treats that as an identity change. Storage is intact, but the history list shows different contents.

**The add-in's address changed.** Check whether the add-in is now served from a different host, from a different port, or over `http` instead of `https`. Each of these gives it a new, empty store. The previous store still exists on the device, though nothing reads it.

**The device was rebuilt or reimaged, its profile was wiped, or it went to someone else.** The data is lost unless someone exported it beforehand, and the loss covers uploaded skills, connector registrations, and credentials as well as chat history. Anthropic does not back up this data, so there is no copy to request. Add an export step ahead of future rebuilds and handovers.